**When a computer's own managed settings stop Code sessions in Claude Desktop**

*Q: We use claude.ai admin settings, so do local-session and password bans in a machine's own Claude Code managed settings matter?*

They do, after breaking changes in Claude Desktop v3.1623.0 (2026-10-20). Where claude.ai admin settings apply, these bans in the computer's own managed settings began applying too:

- `disableDesktopLocalSessions` stops Code sessions on that computer from starting or resuming. Sessions already running continue.
- `disableSshSavedPasswords` keeps passwords already saved, but they aren't offered or used.

A managed-settings file on the computer that fails to load also keeps local Code sessions from starting or resuming until it is fixed. Check how `disableDesktopLocalSessions` is written, too: the text "true" was changed to work like the boolean, whereas earlier versions ignored the text.